# Decision guide: effort or prompt wording for adaptive thinking?

Under adaptive thinking, Claude judges each request and decides how much reasoning it deserves. Developers have two ways to shift that judgment: the effort level (`low`, `medium`, `high`, `xhigh`, `max`) and instructions in the prompt.

**You want to set a fixed number of thinking tokens.** That option doesn't exist here. Adaptive thinking accepts no `budget_tokens`, and code built around such a budget has to be migrated from extended thinking.

**You want more or less thinking across your traffic.** Change effort. Its levels are calibrated, which makes it preferable to wording, where the result is sensitive to the exact phrase.

**Effort is set, and you added a prompt line that did nothing.** Replace the line with a more direct phrasing.

**One difficult turn comes late in a long conversation.** Use the prompt. Claude tends to think less per request as the conversation grows, so that turn needs a nudge. Appending `Please think hard before responding.` to the user message steers the single turn and leaves the cached prompt as it is.

**You want faster answers.** You can end a user message with `Answer directly without deliberating.`, but accept the tradeoff knowingly: less thinking can lower quality on tasks that need it. On Claude Fable 5.2, Claude Sonnet 5.5, and Claude Haiku 5.5, a prompt doesn't reliably reduce thinking, so lower effort on those models.